The `supplier-quote-request` skill in Claude for Manufacturing tells Claude to emit each supplier email draft directly in the reply, enclosed by its own delimiters. The skill's example looks like this:

```
=== SUPPLIER EMAIL — SENDABLE — VEND-5133 Example Plating ===
…
=== END ===
```

Saving a copy of a draft to a file does not replace the version in the reply; every draft must still appear there in its own block.